The audit report is where the results of an eval health audit for a Claude API application reach a human, and it is written as observations and suggestions. The checks behind it are declarative, but the report does not hand down verdicts. The reason is that the eval's author almost always has context that justifies choices an outsider would flag as problems.